While merging notes from two colleagues, a medical writer finds that one refers to a compound by a code of letters and digits and the other uses a drug name. She cannot tell whether they are describing one drug or two, and counting it twice would spoil her summary table.

The Maven Bio connector, listed as a plugin in the Claude marketplace, handles this kind of mismatch. According to its listing, it resolves messy names, aliases and internal codes to canonical entities, that is, to one standard record for each thing. The listing's example is that "AZD6738" and "ceralasertib" land on the same drug. The writer asks Claude in plain language using either label, and resolving the entity is the first step Claude takes before pulling records.